Personal Finance in Claude is opened from Claude's sidebar once it appears there. Anthropic's suggested start is to connect one account and ask a single question, such as "Can I afford a trip this spring?" The Help Center has the setup steps and explains how data is used and kept, while the Privacy Center holds more privacy details.